**"model not found" (404) on Agent Platform**

"model not found", a 404 error, can block Claude Code on Google Cloud's Agent Platform (Google managed). First confirm that the model is enabled in Model Garden, the part of the Google Cloud console with a card for each model. Next verify that the model is available in the location you specified. With the region `global`, look in Model Garden under "Supported features" to check that your models support global endpoints.